**My company has a BAA with Anthropic. Could we get Enterprise Frontier Safeguards by going through Amazon Bedrock or Google Cloud?**

Not at present. For a company with a Business Associate Agreement (BAA) with Anthropic, Enterprise Frontier Safeguards (EFS), which is in beta, is currently unavailable on both Amazon Bedrock and Claude Models on Google Cloud (Google managed).

Claude Platform has its own condition to consider. There, accepting the terms opens EFS only to organizations that don't process protected health information (PHI), and a BAA makes no difference to that condition.